**Letting Claude Code background sessions skip worktrees**

Some repositories are a poor fit for worktrees. For those, Claude Code 2.1.143 (May 15, 2026) provided a way for a background session to make its edits straight in the working copy, with no `EnterWorktree` step. The behavior is turned on by giving the `worktree.bgIsolation` setting the value `"none"`:

```
worktree.bgIsolation: "none"
```